An effort level (how deeply Claude reasons) can enter a Claude Code session in several ways: the model's own default, a skill's or subagent's `effort` frontmatter, the `CLAUDE_CODE_EFFORT_LEVEL` variable, the `--effort` flag, the `/model` picker or `/effort`. All of them are subject to the `maxEffortLevel` cap, available from v2.1.267, which lowers a higher request to the capped level. This holds for all providers, among them Microsoft Foundry, Amazon Bedrock and Google Cloud's Agent Platform. Enforcement happens on the client, however, and some requests can exceed the cap as a result.